Tomás builds mobile apps and has arrived at the Agent Battle workshop without Claude Code on his laptop. Everyone around him is getting a local Minecraft world running, and he wants one command that does the same for him.

That command is `setup.sh`, the participant launcher in the `agent-battle/` directory of Anthropic's `anthropics/cwc-workshops` repository. It covers four things: dependencies, the Minecraft server, the bot, and the relay, which is the bot's connection through the event server. It is the same script that the `/cwc-setup` command in Claude Code uses, but Tomás has to troubleshoot it himself. After exporting `ANTHROPIC_API_KEY`, `PARTICIPANT` and `MINECRAFT_EULA=accept`, he runs:

```bash
./setup.sh
```

The script reads the event server URL and world seed from `.env.event` automatically. If something breaks later, the blunt fix is:

```bash
./setup.sh --restart && rm -f .agent_cache.json
```